**No reaction and no reply from Claude in Slack**

You type `@Claude` in Slack and nothing happens: your message gets neither a reaction nor an answer. The cause can range from a missing app to a channel where the feature is switched off. Begin by confirming that the workspace has the Claude app installed. Next, confirm that Claude has been added to the channel. Last, find out whether Claude Tag, the feature that answers those mentions, is turned on for that channel.